A volunteer coordinator named Tunde wants a site for a neighborhood tree-planting project and wonders what he has to prepare before asking an AI tool to build it. He plans to use the B12 Website Generator extension for Claude, which creates websites with AI and is powered by B12.

Two inputs are required. The first is a name for the project or business. The second is a description of that project or business, covering things such as its goals and structure. A name alone isn't enough, since the extension needs both to create a website.

Tunde therefore writes down the name, "Maple Street Tree Crew." His description gives the goal, recruiting weekend volunteers, and the structure he has in mind: an introduction, a planting schedule and a sign-up section. With the name and description ready, he has what B12 Website Generator asks for.